Reviewers at a wedding-planning software company dislike that "we pay" is signaled only by a missing field. They ask the developer to state the payer outright when the company covers a venue's demo request to Claude.

Linked billing, a Claude Platform OAuth beta feature for charging Claude API requests to a customer's organization, accepts an explicit `billing_policy` whose `bill_to` is `"self"`. Sending `billing_policy` at all requires the `user-profiles-billing-2026-10-01` beta header, even when the operator is the one paying. In the Python SDK that means `client.beta.messages.create` with `betas`, plus the venue's user profile ID:

```python
import anthropic

client = anthropic.Anthropic()

message = client.beta.messages.create(
    model="claude-opus-5-6",
    max_tokens=1024,
    messages=[{"role": "user", "content": "Hello, Claude"}],
    betas=["user-profiles-billing-2026-10-01"],
    user_profile_id="uprof_01HV9Z",
    billing_policy={"type": "billing_policy", "bill_to": "self"},
)
```

An organization that Anthropic has limited to billing customers gets `linked_billing_required` for this request.